Marisol runs proposals for a mid-sized engineering firm. Her team keeps its approved answers and its open bids in one system, and she wants to work on them while talking with Claude instead of copying text between windows.

The Loopio plugin for Claude is built for this. Its Claude Marketplace listing describes Loopio as an AI-powered RFP (request for proposal) and proposal response platform. The plugin connects Claude to Loopio so that users can securely access and manage their content Library and can coordinate and respond to Projects with Claude.

There is one condition: an active Loopio subscription is required. If Marisol's firm has one, she can open the listing at https://claude.com/marketplace/plugins/loopio and choose "Add to Claude."